**Sending an MCP server a task ID that it does not recognize**

When a client polls an MCP task with `tasks/get` and the `taskId` is invalid or refers to no task, the server is required (MUST) to answer with a JSON-RPC error. If the same bad identifier arrives in `tasks/update` or `tasks/cancel`, returning that error is recommended (SHOULD) and not mandatory. In all three cases the code is `-32602`, named Invalid params. These rules come from SEP-2663, the Tasks Extension proposal for the Model Context Protocol, created 2026-04-27 and preserved in Final status as a historical record; later changes appear only in the current specification.